**One app, quick labels and careful reviews**

An application built on the Claude API might tag short messages in one place and review long proposals in another. Token efficiency matters more for the tags, and thoroughness matters more for the reviews. What differs between the two jobs is how many tokens Claude should spend per response, and Claude Platform lets a developer control that with effort.